Gareth administers the Windows PCs in a university teaching lab and installs all software through WinGet so that his setup script stays uniform. An instructor wants students to have a command-line coding assistant this term, and Gareth needs to know whether it will need maintenance after day one.

Claude Code has a WinGet package, so it fits his script:

```powershell
winget install Anthropic.ClaudeCode
```

It does need maintenance, because WinGet installations of Claude Code do not auto-update. The lab machines get the latest features and security fixes only when this command is run, so Gareth should run it periodically during the term:

```powershell
winget upgrade Anthropic.ClaudeCode
```

The native install, which is Claude Code's recommended method, behaves differently and updates automatically in the background.